Legacy Zero Data Retention (ZDR), when held together with a Business Associate Agreement (BAA), determines where a company runs the Enterprise Frontier Safeguards (EFS) beta on Claude Platform. EFS goes in a new organization, and the company should talk to its Anthropic account team about that organization before accepting the terms. Workloads with protected health information (PHI) depend on the BAA. If its coverage relies on Legacy ZDR, they run in the Legacy ZDR workspace, in an organization lacking the no-PHI record (Anthropic's record that an organization doesn't process PHI). If not, they run in a separate organization with HIPAA readiness on.